# How to Prepare a Linux Machine for the Zoom Video SDK

These steps follow the `video-sdk/linux` skill of the Zoom plugin for Claude, which guides C++ development with the Zoom Video SDK on Linux.

**1. Install the system dependencies with apt.**

```bash
sudo apt update
sudo apt install -y build-essential gcc cmake
sudo apt install -y libglib2.0-dev liblzma-dev libxcb-image0 libxcb-keysyms1 \
    libxcb-xfixes0 libxcb-xkb1 libxcb-shape0 libxcb-shm0 libxcb-randr0 \
    libxcb-xtest0 libgbm1 libxtst6 libgl1 libnss3 libasound2 libpulse0
```

**2. Leave system Qt5 uninstalled.** The SDK needs Qt5, but it bundles its own copy. Take the libraries from `qt_libs/Qt/lib/` in the SDK samples.

**3. Fill `lib/zoom_video_sdk/`.** The main SDK library, `libvideosdk.so`, comes from the SDK tarball. Next to it go the required `libcml.so`, the audio codec `libmpg123.so`, the `cpthost` host binary, and the five Qt5 libraries: `libQt5Core.so.5`, `libQt5Gui.so.5`, `libQt5Network.so.5`, `libQt5Qml.so.5` and `libQt5Quick.so.5`.

**4. Create a symlink for every Qt5 library.** The skill marks copying and symlinking Qt5 as critical.

```bash
cd lib/zoom_video_sdk
ln -sf libQt5Core.so.5 libQt5Core.so
ln -sf libQt5Gui.so.5 libQt5Gui.so
# ... repeat for all Qt5 libs
```

**5. Handle audio if the machine is headless.** With no soundcard, either run `sudo apt install -y pulseaudio` or use a virtual audio speaker/mic in code. The skill recommends the virtual audio route.

**6. Create the log directory.**

```bash
mkdir -p ~/.zoom/logs
```